Mei has just taken over a logistics codebase and is tired of explaining the same build commands to her coding agent every morning. She wants one place where that background lives.

Anthropic's AI-native SDLC playbook, written by Louis Claxton and dated August 21, 2026, answers this with CLAUDE.md, a file Claude reads when each session starts. The playbook advises beginning inside the repo with:

```
/init
```

Claude looks through the repository and produces a first version of CLAUDE.md from what it finds there. That draft is only a starting point. Mei then trims it to what someone joining the team would need on their first day. Three kinds of content should survive the cut: the commands for building, testing and linting; the conventions that actually matter; and the mistakes Claude keeps making in this codebase.